The runner for the Freeform breakout in Anthropic's agent-sdk-workshop warns about an empty system prompt when it is started before any configuration has been done:

```bash
./workshop breakout freeform
```

Freeform is the build-your-own exercise, and it ships with a blank system prompt and commented-out stubs. The warning is therefore expected on a first run, and it serves as the participant's cue to go and fill in `config.py`.